An engineer on an insurance team had rewritten three modules and wanted the old-versus-new comparison repeated rather than taken from the build notes.

The `/code-modernization:modernize-verify` command of the Code Modernization plugin does this when `analysis/$system/equivalence/cases.json` exists, where `$system` is the system's name. Claude re-runs the new side, using the script named in `new.command` when one was recorded, and then runs:

```
python3 "${CLAUDE_PLUGIN_ROOT}/scripts/compare.py" analysis/$system/equivalence/cases.json --out analysis/$system/EQUIVALENCE.json
```

With several modules, as in his case, each module keeps its own `cases.json` and `fresh-cases.json` in `analysis/$system/equivalence/<module>/`, and `compare.py` runs on each. The proof pack, the script-built output that gives each module its verdict, judges the cases files itself. The file written by `--out` therefore only feeds the report.